**How chain length affects progress updates**

A progress update (beta, Claude API) is a `thinking` block holding a brief note, placed right before the `tool_use` or `server_tool_use` block that it introduces. Each tool call has at most 1 update before it, and none is guaranteed. Supported models, including Claude Opus 5.5, Claude Mythos 5.2 and Claude Sonnet 5.6, write fewer of them in long chains of tool calls. An agent that runs many consecutive calls can therefore go quiet while it keeps working. A system prompt request, or a reminder sent after silent steps, asks Claude for more.